Of the three outcomes a custom tool call can receive in Claude Managed Agents (beta), just one lets the application execute the tool right away and report the result back to the session. The other two require either a confirmation first (`ask`) or skipping the call (`deny`). The go-ahead outcome is `allow`, read from the call's `evaluated_permission` value (`evaluatedPermission` in Java and PHP, `EvaluatedPermission` in C# and Go). Sending the custom tool result afterward is the application's job, and calls that have already closed should not be run.